The built-in hillclimb adapter, the component that reads a run directory and produces `state.json` for the report renderer, looks at `.claude/hillclimb/<flow>/_state.json`. When `perf_fields` (runtime fields) or `metrics` (grading criteria) are present there, it passes them through. Writing that file is therefore the way to override the columns of `report.html` while keeping the built-in adapter.

```json
{
  "metrics": [ { "id": "passed", "kind": "binary" } ],
  "perf_fields": [ { "id": "cost_usd" } ]
}
```